A procurement specialist at a publishing house must choose tools for a new agent, one paid and one free. He needs to know what to ask the seller and whether the free option needs checking too.

Anthropic's "Zero Trust for AI Agents" guide covers both under vendor assessments. Before adoption, he should review each tool provider's security practices, update mechanisms, incident history and vulnerability response capabilities. His third-party risk process should explicitly ask suppliers how they are preparing for AI-accelerated exploit timelines and whether they scan their own code.

Free and open source software (FOSS) is included. The guide says to download it, assess the code directly and evaluate the provider. A large community and a long history of support would indicate that the original author isn't directly adversarial, but another submitter could still insert malware.